For a one-afternoon cleanup of members and workspaces, the maintainer of a chess-lesson app would rather not create a stored secret. He has the admin role in the Claude Console organization and the latest `ant` CLI.

A short-lived token with the `org:admin` scope fits a person at a terminal. The commands change environment variables, so he opens a shell reserved for administration:

```bash
ant profile list
unset ANTHROPIC_API_KEY
ant auth login --profile admin --admin
export ANTHROPIC_AUTH_TOKEN=$(ant auth print-credentials \
  --profile admin --access-token)
```

The first line lists his profiles, with an asterisk on the active one, which he notes to switch back later. The second removes the key that the SDK and CLI would otherwise use in place of the token. The third signs in under a separate `admin` profile and makes it active in his other shells too. The last exports the token. Organization webhooks need a different sign-in.